An announcement to your customers that their Claude requests have zero data retention (ZDR) has to wait until several things are done: access is on, each customer's eligibility is recorded, each one is marked as eligible on their user profile, and their requests have been moved. The technical steps run in a fixed sequence, beginning with the access check, continuing with the marks, and ending with the traffic move into the workspace with ZDR.